**I want to indent nested subagents in my UI. Does the TypeScript Agent SDK report how deeply nested a subagent is, and does counting start at zero?**

It reports nesting through `spawn_depth` on `SDKTaskStartedMessage` (the `task_started` system message), and the count for subagents starts at one. A subagent spawned by the main thread has depth `1`. If that subagent spawns another, the new one has depth `2`, and the pattern continues for deeper levels.

Claude Code fills in `spawn_depth` only for `"local_agent"` tasks, which are subagents, so Bash commands, Monitor watches and other task types won't have it. The field requires Agent SDK v0.3.238 or later.